**Spans print locally but are missing from the dashboard**

A developer sees spans for Claude requests on the console, yet nothing arrives in the observability platform. This matches how the work is divided. The Anthropic SDK produces its OpenTelemetry spans within the application, and carrying them to a platform is a separate job. A console exporter prints spans; replacing it with an OTLP exporter aimed at the platform sends them there. The component responsible for delivery is the application's OpenTelemetry exporter.